A business development lead has two similar listed companies in mind and asks how her target will be set beside them, and what happens if she names none. In S&P Global's Corporate Development (Corp Dev) tear sheet, the trading multiples table for a public company has columns for the company, each peer and a Peer Median. Its rows are EV/Revenue (NTM), EV/EBITDA (NTM), Revenue Growth % and EBITDA Margin %, where EV is enterprise value and NTM is next twelve months. If she provides comps, meaning comparable companies, each is shown in its own column. If she provides none, the skill tells Claude to use the competitors tool to identify 3-5 public peers and pull those four metrics for each.